**Tracking per-artifact exceptions to the external sharing setting**

While external sharing is turned off for the whole organization, an organization admin can still permit a single artifact to be shared by link with people outside it, and can later take that permission back. Both events appear in the Claude Compliance API, in the results of `GET /v1/compliance/activities`, under the type `claude_artifact_external_sharing_permission_updated`. A grant shows `action` as `allowed` and a withdrawal shows it as `revoked`; `unspecified` is the third listed value. The affected artifact is identified by `claude_artifact_id`.